Two failures in Claude for Outlook lead to one message under sensitivity label blocking (Enterprise plans): an unreadable Microsoft Purview label, and a blocked-label list that did not load. The first thing to do is choose "Try again" and complete the Microsoft sign-in. Updating Outlook or moving to Outlook on the web is the answer to the text "This Outlook client doesn't support Microsoft Graph sign-in". In the remaining cases, the admin should check Microsoft Graph consent. The message that calls for these steps is "Can't check this email's label".